**Q: Sketching a sequence diagram for our first Claude tool integration in Python. One user message, one function call. How many trips to the API should I draw?**

Draw two. The smallest tool-using program on the Claude API has one tool, one user message, one tool call and one result, and it calls `client.messages.create` twice.

1. **First request:** you send the user message and the `tools` array. In Anthropic's calendar example with `claude-opus-5-6`, the response has `stop_reason: "tool_use"` and a `tool_use` block describing the call.
2. **Between the requests:** your own code runs the tool.
3. **Second request:** you send the conversation so far plus a `tool_result` block. The response has `stop_reason: "end_turn"` and the natural-language answer.

Tasks that need several tool calls require a loop that repeats steps 2 and 3.